**Keeping a deny list current as Claude Desktop gains servers**

A deny list that blocks Claude Desktop's own tools in Code tab sessions can fall behind, since Desktop may introduce further MCP servers after the list was written. Each newcomer needs its own deny rule in managed settings, and the rule uses an underscore (`_`) wherever the server's name has a space or a period. To learn what a new server is called, check the `tool_decision` events and read the `mcp_server_name` value in them.